**Which runner did a requeued Claude Code session leave?**

After an admin requeues a session in a self-hosted Claude Code runner pool, the runner it was taken off can be read from the Compliance API. A value such as "ccrunner_01HX..." appears in the optional `excluded_runner_id` field, which is tied to the `"requeued"` value of `action`. The session itself is in `session_id` (for example "cse_01HX..."), and the pool whose queue holds it is in `runner_pool_id` (for example "ccpool_01HX..."), an optional field filled when the pool is known. All three fields belong to the `claude_code_runner_pool_session_queue_updated` activity from `GET /v1/compliance/activities`.